Because slides holding nothing but text are forgettable, each one should include an image, chart, icon or shape. Four layouts make room for such visuals. Text can sit left of an illustration in two columns; rows can pair an icon in a colored circle with a bold header and a description; content blocks can form a 2x2 or 2x3 grid; or a half-bleed image can take one full side with content overlaid. The rule and the layouts are Anthropic's guidance to Claude in the pptx skill of the anthropics/skills GitHub repository.